Kenji maintains a writing app that shows a small byline above each part of a reply. After a mid-reply handover between models, the byline kept displaying the model his app had asked for, even though another model wrote the rest.

The correct name is in the response itself. In the beta Messages API (`POST /v1/messages`), a content block with `type: "fallback"` marks the handover, and its `to` field (`BetaFallbackInfo`) names the fallback model that produces the content following the block. The value of `to.model` is always the canonical id. This differs from `from.model`, the model that declined, which echoes the caller's own `model` string, alias included, when the requested model is the one that declined.

Kenji can iterate over `content`, and on each `fallback` block switch the byline to `to.model` for the blocks that come after it.